A lawyer holding a contract and a stack of amendments may want an account of everything that has shifted since the original, or the wording of one clause as it stands today. Both answers come from reading the base agreement and every amendment in date order, then either summarizing the changes across the contract or tracing the chosen provision version by version to the language that now controls. Anthropic's claude-for-legal repository on GitHub packages this work as amendment-history, a skill in its commercial-legal (Commercial Counsel) plugin.